Fetching a Workspace with AWS credentials involves a URL containing the AWS region and a request signed with SigV4:

```bash
curl https://aws-external-anthropic.$AWS_REGION.api.aws/v1/organizations/workspaces/$WORKSPACE_ID \
    -H 'anthropic-version: 2026-10-21' \
    --aws-sigv4 "aws:amz:$AWS_REGION:aws-external-anthropic" \
    --user "$AWS_ACCESS_KEY_ID:$AWS_SECRET_ACCESS_KEY" \
    -H "x-amz-security-token: $AWS_SESSION_TOKEN" \
    -H "anthropic-workspace-id: $ANTHROPIC_AWS_WORKSPACE_ID"
```

`$AWS_REGION` occurs twice, once in the hostname and once in the signing string. Two separate variables hold workspace IDs: `$WORKSPACE_ID` in the path names the Workspace to retrieve, and `$ANTHROPIC_AWS_WORKSPACE_ID` fills the `anthropic-workspace-id` header. This is how the Get Workspace endpoint is called on Claude Platform on AWS.